**Recognizing a `telemetry_destination_workspace` object**

A JSON object whose `type` is `"telemetry_destination_workspace"` is an entry on a telemetry destination's workspace list in the Claude API. Beside `type`, the sample entry below carries a `workspace_id`, a `telemetry_destination_id` and a `created_at` timestamp.

```json
{
  "created_at": "2019-12-27T18:11:19.117Z",
  "telemetry_destination_id": "telemetry_destination_id",
  "type": "telemetry_destination_workspace",
  "workspace_id": "workspace_id"
}
```

Objects like this one fill the `data` array in the example 200 response of the beta endpoint List Telemetry Destination Workspaces.